A weather-briefing app for sailors has an agent whose model requests are tied to one geography. After a developer swapped the model for a single run, that run was no longer tied to it, though nobody had touched a location setting.

In Claude Managed Agents (beta), the geography pin is `inference_geo`, and it lives inside the `model` object. A `model` override in `agent_with_overrides` (per-session changes to an agent) replaces that object in full, so it also decides the pin. Including `inference_geo` pins the geography that serves the session's model requests. Leaving it out clears the agent's pin, and the session then follows the workspace's `default_inference_geo`.

To keep the pin, restate `inference_geo` beside the model `id` in the override. The overridden value is validated against the workspace's `allowed_inference_geos` when the session is created.